Immutable audit trails with integrity verification are the Enterprise tier of action logging in Anthropic's guide "Zero Trust for AI agents". Logs of agent actions are written to append-only storage, their integrity is verified cryptographically, and they are replicated to prevent single-point tampering. Enterprise, the tier that the guide recommends for most organizations with significant deployments, is where immutability is introduced, and its purpose is to prevent unauthorized changes to the record.